A novelist's writing tool keeps one long-running conversation open per manuscript. One morning every new message in the older conversations fails, and the developer's retry loop changes nothing.

The event stream explains it. In Claude Managed Agents (beta), once the model of an existing session's agent is retired, each new turn fails with a `session.error` event of type `model_request_failed_error`. Retrying starts another turn against the same retired model.

Updating the agent won't rescue those sessions, since an existing session can't change its model and a `model` update takes effect on the next session created. The developer updates the agent to a supported model, then creates a new session with the updated agent, using `client.beta.sessions.create()` in Python or `POST /v1/sessions` over HTTP. Doing this before the date on the Model deprecations page avoids the failed turns.